**Q: Setting up the initial `messages` list for a Python tool loop on Claude Fable 5.1. Should the batching reminder be in there from the start?**

In the batching loop, it isn't. The list opens with the user's request alone:

```python
messages = [
    {"role": "user", "content": "Summarize pyproject.toml and README.md."}
]
```

The reminder asks the model to request, in one response, every item that doesn't depend on another's result. It enters only when the loop sends back the first set of tool results. At that point the loop appends the results as a user message, then the reminder as a turn-scoped system message: `role: "system"` with `clear_at: "next_user_message"`, a beta feature requiring the header `mid-conversation-system-clear-at-2026-08-21`. A fresh copy follows each later round of results.